**Control band**

A control band, in the Stage 6 monitoring loop of Claude Academy's AI-native SDLC playbook, is a range around a metric's normal level. The detection script takes that normal level as the mean of the last 30 days of hourly readings. It also works out sigma (σ), the standard deviation, which measures how far readings usually stray from the mean. The 1σ band ends at the mean plus one σ, the 2σ band ends at the mean plus two, and so on. The script invokes Claude when a band is breached, according to configured response tiers.